# Three grounds for Solvely's choice of Claude, compared

Anthropic's case study on Solvely.ai, an education company with an AI learning platform, gives three different kinds of reason why Solvely builds on Claude. They concern how Claude communicates, how it codes, and what Anthropic stands for.

| Ground | What Solvely found | Why it mattered to Solvely |
|---|---|---|
| Language | More personalized interactions | Tutoring in social science and the humanities |
| Coding | Ability to build real-time interactive visualizations | Keeping a young user base engaged |
| Values | Alignment with Anthropic's mission | A shared commitment to accessible, equitable education |

**Language** came first. Dr. Nick Yuan, Solvely co-founder and AI Lead, contrasted Claude with unnamed competitors: "When you talk to some other models, it's rigorous but feels more like a chatbot. Claude feels very personalized—like you're actually talking to someone." His remark names no Claude model version.

**Coding** emerged later, as the platform evolved. This ground is tied to a specific model: Claude Sonnet 3.7's improved performance cut generation time for visualizations from minutes to seconds, a change the case study calls critical for engagement.

**Values** is the least technical ground. Yuan said that Anthropic's broader mission resonates with Solvely, and that working with Claude "feels like a true partnership in pursuit of something meaningful."

Separately, the case study reports a benefit inside the company. Solvely's product managers and designers said work that used to take five days was finished in one or two, which let them iterate rapidly using Claude's feedback.